**Q: I assumed the litigation-legal portfolio rollup includes closed matters unless I filter them out. Right?**

It works the other way. By default, `/portfolio-status` in Anthropic's claude-for-legal litigation-legal plugin covers active matters only and excludes anything with `status: closed`. Passing `--all` brings closed matters in. The skill defines five flags:

- `--all` includes closed matters.
- `--risk=high` filters by risk band, and also accepts `critical`, `medium` or `low`.
- `--stale` shows only matters whose `last_updated` is more than 30 days old.
- `--type=employment` filters by matter type.
- `--owner=[name]` filters by the business, HR or comms owner.

A view of only the stale matters, for example, comes from:

```
/portfolio-status --stale
```